Kenji manages cloud resources for a media company with separate Anthropic workspaces for editorial, advertising and research. The research lead asks whether her team's workspace is covered by the company's trace collector.

In the Anthropic Terraform provider's `anthropic_beta_telemetry_destinations` data source, `items.workspaces` describes which of the organization's workspaces a telemetry destination covers. It has three read-only nested attributes: `all`, `exclude` and `include`.

A destination covers a workspace when its `workspaces.type` is `all`, when its `include` list has the workspace, or when its `exclude` list doesn't have it. Kenji can inspect `workspaces` on each entry in `items`. He can also pass the research workspace's ID (`wrkspc_...`) in the optional `workspace_ids` argument, which returns only the destinations that cover at least one of the listed workspaces. Destinations in either state, enabled or disabled, can match that filter.